Publishing a new ad is called "The highest-risk action in this skill" in the Change Playbook of the ad-manager skill, part of Anthropic's small-business plugin. The ad is public, carries the owner's brand, and begins spending money the moment it goes live. Before the approval gate, Claude is told to show the owner the complete ad exactly as it will appear: headline, body, image, destination link, call to action, audience and budget. The image is the Canva asset, or the brief if Canva is not connected.